Low effort, set as `low` on the effort parameter, should be reserved on Claude Opus 4.8 for short, scoped tasks and for latency-sensitive workloads that are not intelligence-sensitive. Effort is the setting that gives up capability for faster speed and lower costs. The level comes with a warning: on moderately complex tasks, running at `low` carries some risk of under-thinking.